`mcp-tunnel` serves as the standard install name for a Claude Enterprise MCP tunnel deployed with Helm. Reusing an existing install's name can replace its running stack. Choose another name that contains `mcp-tunnel` if a tunnel stack already runs in the `mcp-tunnel` namespace, if you want a different release name, or if, with Argo CD, an Application or an earlier install's namespace has the name (unless you reuse your files after a compromise). Use the chosen name in every step and command for that install, the namespace included.